Three policy types are available for governing the execution of a memory tool, such as `memory_write` or `memory_search`, in Claude Managed Agents on Amazon Bedrock. They are an always-allow policy (`BetaManagedAgentsAlwaysAllowPolicy`), an always-ask policy (`BetaManagedAgentsAlwaysAskPolicy`) and an auto policy (`BetaManagedAgentsAutoPolicy`). Whichever one applies to a memory tool is held in the `permission_policy` field of that tool's configuration.